`agent.mcp_elicitation` should be acted on as soon as it arrives in the Claude Managed Agents event stream on Amazon Bedrock (beta). The event means an MCP server needs a person to act before finishing a tool call. Do not wait for `session.status_idle`, which comes only when every thread is idle. The waiting thread's own `session.thread_status_idle` event has `stop_reason.type` set to `requires_action`, and its `stop_reason.event_ids` holds the id of the elicitation event.